**`complete_tool_workflow(client, user_query, tools)` in Python**

`complete_tool_workflow` is a manual tool loop for the Claude Messages API, written with the Anthropic Python SDK. It begins with one user message and keeps calling the API. A `tool_use` stop reason triggers tool execution and two appends, while any other value returns the response. `execute_tools` stands for the application's own function that runs the tools. Async tools, whose calls may still be running at exit, are not supported.

```python
def complete_tool_workflow(client, user_query, tools):
    messages = [{"role": "user", "content": user_query}]

    while True:
        response = client.messages.create(
            model="claude-opus-5-6",
            max_tokens=1024,
            messages=messages,
            tools=tools,
        )

        if response.stop_reason == "tool_use":
            tool_results = execute_tools(response.content)
            messages.append({"role": "assistant", "content": response.content})
            messages.append({"role": "user", "content": tool_results})
        else:
            return response
```